**I've only ever built single-session agents. When Anthropic pushed 22 million tokens through Claude Managed Agents, how did 201 separate chunks become one report?**

A final session did the merging. Anthropic's internal defect-search benchmark processed the 201 parts in one of two ways. In the solo design, one model ran one session per part, and each session was given the findings so far. In the delegated design, an orchestrator (the lead model) ran at `high` effort through multiagent orchestration, the `multiagent_20261001` type. It called one predefined subagent once for each part, up to 25 at a time, with inline agents and dynamic workflows turned off. The subagent ran at its model's default effort. Both designs then finished with one more session, without subagents, that assembled the findings.